Two rival companies have released invoicing tools aimed at the same freelancers that a product marketer's company serves. His director asks for a short written comparison of the field before next week's strategy session, and he is unsure which Claude tool is meant for that kind of document.

The answer is in the Product Management plugin, listed in the Claude marketplace on claude.com. One of its commands is built for this output:

```
/competitive-brief
```

The command creates competitive analysis briefs, which is the document the director has requested. Analyzing competitors is among the areas that the plugin's listing includes in the full product management workflow, and the listing presents the plugin as a way to "stay ahead of the competitive landscape." The marketer adds the plugin to Claude and uses `/competitive-brief` to create the brief.